**`isolatePeerMachines` in Claude Code**

`isolatePeerMachines` is a Boolean Claude Code setting. When it is `true`, Claude Code asks for your explicit approval before Claude's `SendMessage` reaches one of your sessions beyond this machine, and that prompt appears even in `bypassPermissions` mode. When it is `false` or unset, the default, cross-machine messages skip this approval. The approval requires Claude Code v2.1.224 or later.

```json
{
  "isolatePeerMachines": true
}
```